# Pre-mortem: how ZDR could reach the wrong Google Cloud project

Suppose your company resells Claude through Claude Models on Google Cloud (Google managed) and plans to accept the Platform Zero Data Retention terms. Those terms let you offer zero data retention (ZDR) to eligible end customers, while ineligible ones must stay on standard retention for the covered models. These are the failures to rule out first.

**Failure 1: ZDR spreads further than planned.** On this platform, ZDR can apply to every project linked to your company. That includes projects linked later, whether you or Anthropic links them, and ZDR might extend to models outside your terms.

**Failure 2: you rely on a Google Cloud setting.** A project's own data retention setting might not stop ZDR from applying.

**Failure 3: you plan to reverse it afterward.** You can't undo ZDR here, and your account team might be unable to as well.

**Prevention, option A.** Create a new project for requests that shouldn't get ZDR, and configure it to satisfy the 30-day data retention requirement of the models it calls. Ask your Anthropic account team to keep ZDR off it. Leave it unlinked in the Verification Portal until they confirm.

**Prevention, option B.** This option exists only before you accept. Ask the account team to exclude the linked project that those requests already use. The entire project must then meet the same retention requirement, and acceptance waits for their confirmation.

**Failure 4: eligible traffic moves too early.** Check that access is on before moving anything. For Google-managed projects, as on Amazon Bedrock and Microsoft Foundry, that confirmation comes from the account team. On the other platforms, the company confirms retention settings and sends a test request itself.